The `--all` logout in the `ant` CLI is broad: it deletes every profile and every credential, including ones unrelated to admin work. Following an `org:admin` session on Anthropic's Admin API, it is appropriate only when there is no other profile to switch to with `ant profile activate`. In that case it runs after `unset ANTHROPIC_AUTH_TOKEN`, with `ANTHROPIC_BASE_URL` removed from the command's environment:

```bash
env -u ANTHROPIC_BASE_URL ant auth logout --all
```